**Latest session or a specific one: choosing the Claude Agent SDK option**

An app that extends an existing agent conversation in the Claude Agent SDK has to identify which session (saved conversation history) to extend. One way is to let the SDK take the newest session in the current directory, which needs no bookkeeping and suits an app running a single conversation at a time. That option is continue. The other way is to keep the session ID yourself and supply it, which is the resume option. Either way, new messages are added to the existing session.